On Monday the lead of a moving-company quote assistant signed in with admin rights to create a workspace. On Tuesday he returns to everyday Terraform work and wants his ordinary sign-in back, without juggling environment variables.

Each `ant auth login` makes its profile the active one, and the Anthropic Terraform provider for the Claude API finds the active profile with no variable to set. Monday's command therefore left `admin` active. A second command switches back:

```bash
# Monday
ant auth login --profile admin --scope org:admin
# Tuesday
ant profile activate default
```

One thing can still get in the way. A variable that comes earlier in the provider's credential lookup order, such as `ANTHROPIC_API_KEY`, wins over a login. If his shell has it set, he unsets it before running Terraform.